A help desk lead, Oskar, finds that Claude is sometimes blocked from filing tickets even though IT approved the tool.

In Auto mode in the Claude tab of Claude Desktop on 3P, the safety classifier reviews, and can block, calls to a connector tool whose `toolPolicy` in `managedMcpServers` is `"allow"`. To skip that review, his administrator adds a `permissions.allow` rule to Claude Code managed settings, beside any `autoMode` block:

```json
{
  "parentSettingsBehavior": "merge",
  "permissions": {
    "allow": ["mcp__tickets__create_ticket"]
  }
}
```

Claude then runs the tool with no classifier review, whatever the call's arguments and even if the server marks the tool as destructive. The list should hold only tools that the organization would let run unattended, with destructive ones left out.